In Anthropic's finance plugin, the `audit-support` skill defines what makes an account significant during scoping, the first step of a SOX 404 assessment of internal controls over financial reporting. Its wording is: "An account is significant if there is more than a remote likelihood that it could contain a misstatement that is material (individually or in aggregate)." The skill then lists quantitative and qualitative factors that bear on this judgment.